**Q: I'm new to equity research and using the initiating-coverage skill from anthropics/financial-services. How am I supposed to word the titles on my charts? Real examples would help.**

The skill's Equity Research Initiation Report Template gives this pattern for figure titles: "Figure X - [Company] [Specific Metric] [Type of Chart/Analysis]". The X is the figure's sequential number, followed by a hyphen and a description. Among the template's own examples are "Figure 1 - [Company] Stock Price Performance", "Figure 6 - DCF Sensitivity Analysis ($/share)" and "Figure 7 - Valuation Football Field". Not every example fills each slot of the pattern: the DCF and football field titles leave out the company name, while "Figure 5 - [Company] Gross Margin Evolution" includes it.